**Q: I'm confused. I removed a workspace from one of our telemetry destinations through the Claude API, assuming that would cut off its spans, and now that workspace's spans are arriving at the destination. Did I break something?**

Nothing is broken if the destination uses an `exclude` list. Removal doesn't always mean "stop sending." What `DELETE /v1/organizations/telemetry_destinations/{destination_id}/workspaces/{workspace_id}` does depends on the kind of workspace list the destination has:

- Under `include`, removing a workspace makes its spans stop going to the destination.
- Under `exclude`, removing a workspace makes its spans start going to the destination.

What you saw matches the `exclude` case: the workspace was being left out, and taking it off the list ended that. Look at whether a destination's list is `include` or `exclude` before removing entries from it.